**Q: My app needs to create and edit booking schedules in Zoom's scheduler. Which scope do I need, and what comes with it?**

Two Zoom classic OAuth scopes fit: `scheduler:write` and `scheduler:write:admin`. The classic scopes reference in the Zoom plugin (`partner-built/zoom-plugin` in anthropics/knowledge-work-plugins) describes both as "Manage scheduler" and associates them with an identical set of ten APIs. Schedules and availability can each be inserted, patched and deleted. Scheduled events can be patched and deleted, and no insert API is listed for them. The remaining two APIs are Create shares and Single use link.